**Q: New to this. How do I connect Statsig to Claude, and will my teammate see the same tools I do?**

When you connect the Statsig connector to Claude, you sign in to Statsig and then select two things to authorize: the project and the access level. From then on, the connector uses that authorized project access. Your teammate may not see the same tools, because the available tools depend on each user's access and on the project's configuration. Creating resources or changing configuration, for example, needs write access, and the project's permissions and review requirements still apply.